Back from two weeks away, a medical writer cannot remember how far a draft protocol had got before he left. He had been working with the clinical-trial-protocol skill from the anthropics/healthcare repository, which builds a protocol in steps and saves files in a `waypoints` folder.

If Step 2 (Protocol Foundation) had finished, the file `waypoints/02_protocol_metadata.json` answers his question. Step 2 writes these progress fields into it:

```json
{
  "protocol_status": "foundation_complete",
  "step_2_status": "completed",
  "step_3_status": "pending",
  "step_4_status": "pending",
  "sections_completed": [1, 2, 3, 4, 5, 6],
  "sections_pending": [7, 8, 9, 10, 11, 12]
}
```

Reading these values, he can see that the foundation is done, that Sections 1 through 6 exist, and that Sections 7 through 12 are still to be written in Steps 3 and 4.